Writing "do not" and "will not" in full, in place of "don't" and "won't", keeps contractions out of investment banking materials. Exclamation points are treated as generally inappropriate in those materials as well. Both points appear among the language patterns to avoid in the IB Terminology Reference, a file in the ib-check-deck skill of the pitch-agent plugin in Anthropic's GitHub repository anthropics/financial-services.